The owner of a small pottery shop has an online store but no customer database and no separate payment tool linked. He wants help with customer reviews and sees a requirement that mentions three kinds of tools.

His store is sufficient. In Anthropic's Small Business plugin, a gate is the connector requirement that opens a skill's connected path. The plugin's connector map says that a storefront alone, meaning Shopify or Square, satisfies any gate written as "a CRM, a payments connector, or a storefront." The stated reason is that "order history is who bought what and when." The `review-reputation` skill has a gate of this kind: it requires a CRM, a payments connector (PayPal, Square or Stripe) or a storefront. With Shopify or Square connected, the potter opens that gate without adding a CRM.